**Consistent terminology in Agent Skills**

Consistent terminology means picking one term for a concept and using it throughout an Agent Skill on Claude Platform. The purpose is to help Claude parse and follow the instructions. Three examples show the practice:

- Always write "API endpoint," and do not mix in "URL," "API route" or "path."
- Always write "field," and do not mix in "box," "element" or "control."
- Always write "extract," and do not mix in "pull," "get" or "retrieve."